**Decision guide: what claude-md-improver adds to a CLAUDE.md file**

The claude-md-improver skill in the anthropics/claude-plugins-official repository gives Claude rules for deciding what to flag and what to propose when it audits CLAUDE.md files, which supply project context to Claude Code.

**Should the problem be flagged?** The skill names six common issues:

- Stale commands are build commands that no longer work.
- Missing dependencies are required tools that the file does not mention.
- Outdated architecture means the file structure has changed.
- Missing environment setup means required env vars or config are absent.
- Broken test commands are test scripts that have changed.
- Undocumented gotchas are non-obvious patterns that were not captured.

**Is the addition worth proposing?** Claude is told to propose targeted additions only, focused on genuinely useful information. That covers commands or workflows discovered during analysis, gotchas or non-obvious patterns found in code, package relationships that weren't clear, testing approaches that work, and configuration quirks.

**Should it be left out?** Updates are to stay minimal. The skill tells Claude to avoid restating what is obvious from the code, repeating generic best practices that are already covered, recording one-off fixes unlikely to recur, and writing verbose explanations when a one-liner suffices.

**How is a proposal presented?** Each change names the CLAUDE.md file to update, shows the specific addition as a diff or quoted block, and briefly explains why it helps future sessions.

**When is it applied?** Claude makes the change only after the user approves, using the Edit tool and preserving the file's existing content structure.